An error from the Anthropic Terraform provider before anything is planned can trace back to your latest login. Each `ant auth login` makes its profile active, and an unaliased block setting just `organization_id` accepts what the environment offers, whether the active profile or a federation profile named in `ANTHROPIC_PROFILE`. So `ant auth login --profile research` also switches that block, except when an environment variable ranks earlier in the lookup order. A research profile from another Claude API organization halts both plan and apply. The fix is `ant profile activate default`.